**How to start a sourcing request with supplier-quote-request**

These steps cover the opening of a run of `supplier-quote-request`, the skill in Anthropic's Claude for Manufacturing plugin that prepares requests for quote (RFQs) going out to suppliers.

1. **Describe the need in ordinary words.** The skill is meant for phrases such as "source this part," "send an RFQ to suppliers," "we need an alternate supplier," "get quotes on this," "who else can make this?", "chase the suppliers," "compare these bids," or "we're going with this supplier."

2. **Let Claude find the plant setup.** The skill's first instruction is to run this command from the task's own folder, never changing directory into the plugin:

```
python3 -I <this skill's folder>/../../shared/scripts/plant_setup.py find
```

Claude is then told to carry out the `setup_page_first` step, read the profile at `profile_path`, and read any rate at `rates_path`.

3. **Supply the data.** No connector is required: an uploaded drawing, pasted quantities and pasted bids are enough. With connectors, the skill reads the plant's ERP system (Oracle NetSuite or Infor M3) for the item master, usage history, vendor records and purchase-order history. It reads Microsoft 365 for drawings, specifications, templates and supplier replies.

4. **Know what comes from earlier setup.** Standard quality clauses and terms are taken from `## Plant context`, which is captured during the plugin's `onboarding` skill. Approved suppliers by commodity sit under `### Approved suppliers` within it.

5. **For an event already under way, provide its state.** The skill takes this from the `## Sourcing events` block on the Open work page, or from a table the buyer pastes. Returned bids can arrive as supplier emails (Microsoft 365, read-only), PDFs, spreadsheets or pasted text.